Anthropic's May 13, 2026 guide "Best practices for computer and browser use with Claude" offers strategies for small click targets with the Claude 4.6 family and Opus 4.7. One is to make targets larger when you control the UI, through a lower system DPI, browser zoom or UI scaling settings; the guide says even a modest increase has a disproportionate impact on reliability. Another applies to very small elements such as system tray icons or tiny checkboxes, where keyboard shortcuts or tab-based navigation can be more reliable than clicking.